**Okay, so the morning summary in Cowork tells me a colleague is waiting on my answer. Can Claude help me write back, or is it only for reading?**

It can draft the reply for you. Once Cowork has produced your briefing, ask Claude to write a response to the thread in question. Cowork uses what it knows about the topic: the thread's history, related tasks and your current priorities. Say what you want the message to get across, like this:

"Draft a response to Lisa's vendor contract thread. I want to confirm we're moving forward but need to flag the budget dependency."

This takes you from reading the briefing to acting on it.